**When the credential expires mid-session in Claude Desktop on 3P**

If the inference credential expires during a session, Claude Desktop on 3P (third-party mode) by default reruns the credential helper script, the executable that prints the credential, to recover silently. An administrator whose script depends on user input should disable this behavior by setting a boolean to false. No user approval is needed when the value comes from an MDM profile, the local configuration file or the Enterprise Admin Console. Available from version 1.10628.0 as "Re-run helper for silent refresh", the key is `inferenceCredentialHelperSilentRefreshEnabled`.